`ant beta:sessions create`, `ant beta:sessions:events send` and `ant beta:sessions:events list` together drive a Claude Managed Agents session from the shell with the `ant` CLI. They require an existing agent and environment. The first starts the session, the second posts a user message, and the third reads the conversation once the agent has replied.

```bash
ant beta:sessions create --agent agent_011CYm1BLqPXpQRk5khsSXrs \
  --environment-id env_01595EKxaaTTGwwY3kyXdtbs --title "Summarization task"

ant beta:sessions:events send --session-id session_01JZCh78XvmxJjiXVy3oSi7K \
  --event '{type: user.message, content: [{type: text, text: "Summarize the benefits of type safety in one sentence."}]}'

ant beta:sessions:events list --session-id session_01JZCh78XvmxJjiXVy3oSi7K \
  --type user.message --type agent.message --format auto
```